**Q: Does it matter which credential creates the workspace, and do the storage fields differ between S3 and GCS?**

The credential matters. For a customer-linked Enterprise Frontier Safeguards (EFS) workspace on Claude Platform, make the Admin API create-workspace call with a credential that can attach storage. The credential that you use for customer onboarding calls is not the right one.

The storage fields are the same whether the customer holds an Amazon S3 bucket or a Google Cloud Storage bucket:

| Field | Value |
| --- | --- |
| `safeguards_storage` | The bucket registered for the customer |
| `transcripts_storage` | The same bucket |

One registered bucket goes in both. Keep in mind that the bucket is tied to your organization from its first successful attach.